# Troubleshooting OpenShell by symptom

These symptoms come from the ISSUES.md of the openshell-policy project in Anthropic's claude-quickstarts repository, which ran against NVIDIA OpenShell with the docker compute driver. Each entry gives the version it was seen on.

**The gateway restarts in a loop after preflight passed (0.1.2).** `config preflight` exited 0 on a v2 config with `compute_driver = "docker"`, TLS on through `OPENSHELL_TLS_CERT`/`_KEY`/`_CLIENT_CA`, and `gateway_jwt`, but without `guest_tls_*`. Startup failed with:

```
gateway TLS requires guest_tls_ca, guest_tls_cert, and guest_tls_key in [openshell.gateway] when using the docker compute driver
```

**The config is fixed, but the gateway still fails (0.1.2).** After several failed startups, the next one reported:

```
failed to create extractor container …: Conflict. The container name "/openshell-supervisor-extract-1-0" is already in use
```

A stopped extractor container from an earlier attempt remained and needed manual removal. The project expected OpenShell to remove it on failure, or to reuse or replace it on the next start.

**A request from a sandbox fails with no explanation (0.1.2).** With no rule allowing the host, curl reported `(7) Failed to connect` immediately. The supervisor's log showed `DENIED` with `[reason:transparent_tcp_policy_denied]`. The 403 with a JSON body that the logging docs attribute to the HTTP CONNECT proxy did not arrive, so the agent had no structured reason.

**An old sandbox stops responding (0.0.116).** With `gateway_jwt.ttl_secs` set, a sandbox older than the TTL lost its supervisor-to-gateway channel with `ExpiredSignature`, because nothing renewed the token. Log and denial flushes stopped, policy stopped refreshing, and `sandbox exec` failed. This had not yet been re-checked on 0.1.2. The project leaves `ttl_secs` unset and notes that long-lived sandboxes are the ones exposed.